`chmod 644 data/tls.key` is a required step in the setup run by `/create-docker-mcp-tunnel`, the command of the mcp-tunnels plugin that stands up an Anthropic MCP tunnel with Docker Compose. OpenSSL writes the server key with mode `0600`. The mcp-proxy container, which holds Anthropic's proxy, runs as a non-root user and must be able to read that key, so the permissions are changed after the certificate is generated.